**`aws sso login` in Claude Desktop on 3P**

`aws sso login --profile <profile>` is the AWS CLI command that Claude Desktop on 3P runs itself when it uses a named profile for Amazon Bedrock and the cached IAM Identity Center token is missing or expired. The app prompts the user to sign in and runs, for example:

```bash
aws sso login --profile claude-desktop
```

The browser opens for sign-in, and a token is cached under `~/.aws/sso/cache/`. If the token can be refreshed silently, no prompt appears. Users may run the command in a terminal instead, since the app and the CLI share one token cache.